Does the model you call offer server-side fallback, and do you need rules of your own for what follows a declined request? Those answers determine who handles a Claude refusal. If the model lacks server-side fallback, which is true of Claude Haiku 5.5, your code has to resend the request. A need for custom logic points the same way. Either condition leads to writing the retry yourself, triggered by `stop_reason: "refusal"`.